For a case study on startup origins, a business school student needs to know who started an AI slide-making company he uses and whether it was built around AI from day one.

The company is Gamma, the AI-powered presentation platform, and Anthropic's customer story about it gives the history. Jon Noronha, Grant Lee and James Fox co-founded Gamma in 2020 to help invent a new way for people to share ideas. Their first focus was improving the traditional presentation format, which the story says hadn't changed much since PowerPoint introduced the concept of 16x9 slides in the 1980s. Those early explorations were fruitful but didn't feel compelling enough. The student can therefore date the founding to 2020 and treat generative AI as a later turn, since image generators and large language models put the team on a new path in 2022.